Repeating the same on/off flag and permission policy for eight built-in tools is unnecessary in Claude Managed Agents. The toolset `agent_toolset_20260401` lets you state those two values once, as a boolean `enabled` and a `permission_policy` object, and have them cover all of its tools. Where one tool needs something else, an entry for it in the `configs` array overrides the shared values for that tool alone. The optional field that carries the shared values is `default_config`, written as `{ "enabled": bool, "permission_policy": {...} }`.